**Our target bills by usage. Won't Anthropic's unit-economics skill just force the usual ARR metrics onto it?**

No. The unit-economics skill, in the private-equity plugin of the anthropics/financial-services repository, tells Claude to determine the revenue model first and tailor the analysis. For transaction or usage-based businesses it looks at revenue per transaction, volume trends and take rate. It also says that usage-based models call for a focus on consumption trends and expansion patterns rather than traditional ARR (annual recurring revenue) metrics. The other models get their own measures: ARR, net retention and cohorts for SaaS or subscription companies, and contract value, renewal rates and upsell for recurring services. A hybrid business is broken down by revenue stream.